A key that works for polling the work queue does not open memory stores. Requests to the memory store endpoints that use `ANTHROPIC_ENVIRONMENT_KEY`, the environment service key, are rejected in Claude Managed Agents (beta). A self-hosted sandbox whose session uses a memory store therefore needs a different credential, one tied to that session and delivered on the claimed work item: the `secret` (`Secret` in C# and Go). Keep it out of images, shared volumes and logs.